**Q: I've seen review tools produce quotes that aren't really in the contract. Does the corporate-legal tabular-review skill check for that, and what happens when a quote doesn't match?**

It does, through a spot-check in Step 4, the normalization pass. The tabular-review skill in Anthropic's claude-for-legal repository has Claude re-read the document at the cited `location` and compare the stored `quote` character-for-character against the text found there. A mismatch has three consequences. The cell is downgraded to `needs_review`, the state meaning a human must make the call. The note `quote_mismatch` is recorded. The whole column is flagged for a wider spot-check. The skill's reasoning for widening the check is that if one sub-agent composed a quote, others in the same run may have too.